**Q: Text field in my Claude Code mod's pane: does pressing Enter there send the text to Claude?**

Not by itself. When the user presses Enter in an `Input`, the text field element of a Claude Code mod, Claude Code calls your `onSubmit(value)` callback with the field's contents, and no turn begins. That behavior suits something like a notes pane, where `onSubmit` only adds the line to a list, redraws, and saves it. A turn starts only if your callback calls `$.prompt.submit`, so include that call when submitting the field should start one.